/cold-start-interview is a skill in the Commercial Legal plugin for Claude Cowork. Running it starts an interview in which Claude learns your commercial contracts practice, and the skill then writes your team practice profile. Commercial Legal, one of twelve practice-area plugins for legal teams, also ships /review for checking contracts against a playbook of standard positions and /stakeholder-summary for translating reviews into summaries for business readers.